Players of a tabletop role-playing companion save their campaigns and return weeks later. After an update that rewrote the game master's instructions and renamed a dice tool, old campaigns began failing with a 400 error.

The app runs on Claude Fable 5.2, where a request that fails the prefix check gets a 400 error. Resuming a stored conversation after changing `system`, `tools`, or an earlier message can fail that check. The update touched both `system` and `tools`.

Saved campaigns should keep the `system`, `tools`, and message history they already had, with the rewritten versions used for new campaigns only. To change instructions partway through an existing campaign, there are two safe routes. Put the new instructions in the newest turn, or, where mid-conversation system messages are available, append a system message to the conversation.